**Q: My understanding is that Full Protocol Mode in the clinical-trial-protocol-skill only begins at Step 0 when there's no saved work. Correct?**

Correct. Full Protocol Mode, option 2 in the clinical-trial-protocol-skill from Anthropic's anthropics/life-sciences repository, covers Steps 0-5 and runs them sequentially until complete. The skill tells Claude to check first for existing waypoints, the progress files stored in the `waypoints/` directory. If waypoints exist, the workflow resumes from the last completed step and skips the ones already finished. If none exist, it starts from Step 0, which collects the information about the device or drug being studied.